The `testdino-audit` skill's third step comes after the audit context has been fetched from the TestDino MCP server. It tells Claude to review the local Playwright target, meaning the Playwright test code under audit, using the context that was returned. Findings go into a local markdown file, and the skill gives `TEST-AUDIT.md` as an example name. Submitting the completed report follows as a separate step.